**`AnthropicAws` showed up in a code sample someone pasted in chat. What does it connect to, is it generally available, and how does it know my workspace?**

`AnthropicAws` is the TypeScript client for Claude Platform on AWS. It is available in beta, not yet as a general release. You get it from its own package:

```bash
npm install @anthropic-ai/aws-sdk
```

There are two ways to tell it which workspace to use. You can pass `workspaceId` to the `AnthropicAws` constructor, or you can set the `ANTHROPIC_AWS_WORKSPACE_ID` environment variable. If your access to Claude is through Amazon Bedrock instead, the matching clients are `AnthropicBedrockMantle` and `AnthropicBedrock` from `@anthropic-ai/bedrock-sdk`.